Noor is about to move her build-fixing agent from a laptop to a shared server. The agent executes tools as part of its work, and she wants to configure how that execution is contained, not just who signs off on it.

In the Claude Agent SDK, the `sandbox` option controls sandbox behavior for tool execution. The name is the same in both languages, so she sets `sandbox` on `Options` in TypeScript or on `ClaudeAgentOptions` in Python, inside the object passed when the session starts.

Approval is a separate matter with its own options. `permissionMode` / `permission_mode` controls what the agent can do without approval, `allowedTools` / `allowed_tools` pre-approves tool calls, and `canUseTool` / `can_use_tool` takes an approval callback. Noor configures `sandbox` in the same options object as these.